# How to Connect Users to a Deployed Remote MCP Server

A remote streamable-HTTP MCP server runs at a web address and offers its tools over HTTP. According to the remote HTTP scaffold reference in the `build-mcp-server` skill, part of Anthropic's `mcp-server-dev` plugin, users of a deployed server add its URL directly and have nothing to install. The way to add the URL depends on which Claude product the user works in.

**In Claude Code**, one command registers the server under a name:

```bash
claude mcp add --transport http <name> <url>
```

Two optional flags extend it. Adding `--scope user` makes the server global, and adding `--header "Authorization: Bearer ..."` passes authentication to a server that needs it. Both can go on the same command:

```bash
claude mcp add --transport http <name> <url> --scope user --header "Authorization: Bearer ..."
```

**In Claude Desktop or Claude.ai**, the server is added through the settings:

1. Open Settings.
2. Go to Connectors.
3. Choose Add custom connector.

Do not put a remote server in `claude_desktop_config.json`. Remote servers configured in that file are ignored, so the custom connector route is the one to give Claude Desktop users.

**For a public listing**, the reference names a third surface, the connector directory. Anthropic maintains a submission guide for developers who want their server listed in that public directory.